# The help desk hears about blocked uploads second-hand

A photography studio chain has its screening service open a support ticket whenever it blocks an upload to Claude. Photographers still report refused files that have no ticket.

The service is an Inference hooks AI security server (Claude Enterprise organizations only). File checks, in beta, send it a file frame, the request asking for a verdict on an upload, but some files are decided without one:

- Anthropic can refuse a file without sending a frame, for example one over the organization's size limit.
- Anthropic can let a file proceed with no frame, for example one that no file check covers.
- If Anthropic has to send content and can't read the file, it sends no frame, and the **Failure handling** setting decides the file.

For a refusal with no ticket, the help desk should check the file's size and that setting.